`message.stop_reason`, read after `finalMessage()` on each turn, decides whether a streaming loop over the Claude TypeScript SDK's beta tool runner may go on. `refusal` and `schema_enforcement_failed` always stop it. When the turn holds a tool call, any value other than `tool_use` or `pause_turn` stops it too.

```typescript
class TruncatedToolInput extends Error {}

// inside: for await (const messageStream of runner)
const message = await messageStream.finalMessage();
const hasToolUse = message.content.some((b) => b.type === "tool_use");
if (message.stop_reason === "refusal") break;
if (hasToolUse && message.stop_reason === "end_turn") break;
if (hasToolUse && message.stop_reason !== "tool_use" && message.stop_reason !== "pause_turn") {
  throw new TruncatedToolInput(`tool input cut off by ${message.stop_reason}`);
}
if ((message.stop_reason as string) === "schema_enforcement_failed") {
  throw new TruncatedToolInput("output never matched the schema");
}
```